**Old CA revoked, tool calls working on the CA that setup added. Anything left to clean up on our Claude Enterprise MCP tunnel?**

The setup tokens remain. Have an Owner (Owner or Primary Owner) open the tunnel's page in claude.ai and, under **Setup tokens**, revoke every setup token you obtained for this install, skipping those already revoked. On Helm, also delete any `tunnel-setup` Secret, which is where the setup token is stored:

```bash
kubectl -n mcp-tunnel delete secret tunnel-setup --ignore-not-found
```

Use your install's name in place of `mcp-tunnel` if it differs. That completes the switch to the new certificate authority (CA). For research preview tunnels, these instructions hold only on release 3.0.0 or later.